**Polling `GET /v1/sessions/{id}/events` for a Managed Agents session, I never see `event_delta`. Is there a filter I'm missing?**

No filter will bring them back. `event_start` and `event_delta` are the live-preview events of Claude Managed Agents (beta), and they exist only on a live stream that opted in with `event_deltas[]`. The polling endpoint never returns them.

They differ from other events in two more ways. Every other event type is named `{domain}.{action}`, like `agent.message` or `session.error`, and these two are the only exception. They also have no `id` or `processed_at` of their own: the only identifier they carry is the `id` of the event they preview. When polling, read the text from the buffered `agent.message`.